Marco shares one list of tool definitions across his Python application. To enable prompt caching in the Claude API, which reuses repeated content between requests, he set `tools[-1]["cache_control"]` straight on that shared list. He plans to reorder the tools next month and wonders whether his shortcut is safe.

Direct assignment does work, but the recommended pattern copies first:

```python
if tools:
    tools_clone = tools.copy()
    last_tool = tools_clone[-1].copy()
    last_tool["cache_control"] = {"type": "ephemeral"}
    tools_clone[-1] = last_tool
    params["tools"] = tools_clone
```

Two copies are made here: one of the list and one of its last tool schema. The cache control field lands only on the copied tool, so Marco's original definitions stay unmodified. That prevents issues when he later reorders his tools, since the field is applied to whichever tool is last at the time the request is built.